Fullstory, in its Claude marketplace listing, sets itself apart from two other kinds of tooling. It argues that analytics tools give numbers and that error logs only catch code exceptions, while Fullstory shows what users actually experienced, including silent failures that never threw an error. The listing illustrates the difference with an example in which "conversion dropped 12%" becomes "the coupon field fails 5x more for logged-out users."